**Maintainer closed my vuln report without fixing it. Keep pushing?**

Anthropic's advice is to let it go. Among its rules for submitting vulnerability reports upstream, published in "Preparing your security program for AI-accelerated offense," is to defer to the maintainer's judgment. If the maintainer declines the report, Anthropic says you should make peace with that decision. Its stated reason is that "the goodwill from being easy to work with is worth more than winning an argument over one bug." The rule applies whether you were reporting to an open-source project, one of your own dependencies or a vendor.